**Worksheet: what to settle before estimating an agent's cost**

AWS operates and bills the beta of Claude Managed Agents on Amazon Bedrock. Fill in these four lines before you build an estimate for an agent there.

**Line 1: Which model ID will the agent use?**
A new agent needs an inference profile ID, along with an IAM role. An example for a US region is `us.anthropic.claude-sonnet-5-5`. Write down the prefix as a separate decision, because it chooses where the model runs. The inference geo setting, which other guides describe, can't be used on Amazon Bedrock.

**Line 2: Which permission policy does each toolset have?**
The permission policy governs approval of tool calls. With `always_ask`, every call pauses until it is approved, so plan for whoever or whatever answers. With `auto`, the result varies by call: one may run unapproved, another may pause for approval, and another may be denied.

**Line 3: Have you counted the evaluation requests?**
For any toolset marked `auto` on line 2, Claude Managed Agents can send additional model requests to evaluate a tool call. Look up their treatment in the Charges section of AWS's guide to Claude Managed Agents, and use that in the estimate.

**Line 4: What will track consumption per session?**
Session budgets are not available on Amazon Bedrock. Name the part of your application that will read each session's `usage` field (`Usage` in C# and Go) and keep the record. If code ported from the Claude API sets a budget, remove that setting and put your own tracking in its place.